**Q: I'm new to hooks in the Claude Agent SDK. Can a hook that runs at session start make the agent look for skills again, and can it name the session too?**

Yes to both, as of version 0.3.152 of the Claude Agent SDK for TypeScript. That release gave `SessionStart` hooks two new abilities.

To trigger a skill re-scan, have the `SessionStart` hook return `reloadSkills: true`. To name the session, set the title through `hookSpecificOutput.sessionTitle`, meaning the `sessionTitle` field inside the hook's `hookSpecificOutput` object. Both abilities arrived in 0.3.152, so a project on an earlier version of the TypeScript SDK needs to upgrade before its `SessionStart` hooks can use them.